The Model Context Protocol (MCP) community had both a grassroots group and a Steering group for security and for server-identity, so the suggested fix was to merge each community group with its Steering counterpart. Four other Community Working Groups were marked to retire outright: schema-validation, tool-interfaces, load-balancing and agent-comms. These outcomes belonged to the migration path in SEP-1302 (created 2025-08-05, status Final), the proposal that formally defined Working Groups and Interest Groups.